**A result can appear while your tool is still working**

Between the start of a slow custom tool and its final action, the call may already have been answered. With async tools in Claude Managed Agents, the scripts that the agent writes can send a custom tool's result themselves if their calls can use a credential that the API accepts for that. Tool code that is about to send an email, publish a release or do anything else permanent should first confirm that the call's ID isn't among the calls with results. The Python reference client tracks those IDs in a set named `closed`.